Removing a member from a Claude Platform workspace disables some API keys and leaves others running. A key bound to the member who created it stops working once that member is removed, which is the rule for every key in the Claude Code workspace, the automatically created workspace that isolates Claude Code traffic. A key with no owner is unaffected by a user's removal and keeps working. Such ownerless legacy keys are called workspace keys.